A preset, as defined by the `config-guide` skill of the claude-tag-troubleshoot plugin (GitHub repository anthropics/claude-tag-plugins), is a one-click integration template in the admin UI for @Claude. @Claude is the agent that responds when tagged in a connected chat surface. Selecting a preset creates the credential, the network rule and, where applicable, the MCP server entries that a common integration needs. The admin does not have to hand-author each of those pieces.